cloudflared and the tunnel edge sit on the wire between Anthropic's back end and your proxy in an MCP tunnel on Claude Platform (research preview), but they see only ciphertext. The reason is inner TLS, a second TLS session that spans the back end to the proxy and terminates there. That makes the proxy, Anthropic's routing container in your deployment, the first place inside your network where MCP request payloads are readable.